**Q: My manager wants numbers before we add this to our research agent on Claude Opus 5.6. Has anyone measured it?**

```text
Keep each tool output small. Use narrow search terms and print only the few lines or the one section you need. Widen only if the first look misses. The reader sees only your final answer, not your research, so anything you found and left out is lost to them.
```

Anthropic has. In its testing, this text reduced needless research and cut cost by 10–33 percent on document and research tasks. The same testing found slightly lower scores on web research and workflow evaluations, so report both results and check quality on your own tasks. The text goes at the start of the system prompt and isn't recommended for coding.